**Q: I've always assumed the oldest beta header is the safest bet for compatibility, so I default to `mcp-client-2025-04-04` for Claude's MCP connector. Reasonable?**

That assumption fails here. `mcp-client-2025-04-04` is deprecated, and it is not among the MCP connector's required beta headers on any platform. Two headers are listed for Messages API requests on every supported platform (the Claude API, Claude Platform on AWS, Claude Models on Google Cloud (Anthropic managed), and Microsoft Foundry): `mcp-client-2026-11-21` and `mcp-client-2025-11-20`. A third, `mcp-client-2026-09-15`, is listed only for the Claude API and the Google Cloud offering.

Changing the header is one part of the move. The documented migration goes to `mcp-client-2025-11-20` and also relocates tool settings from `tool_configuration` in the server entry to an `mcp_toolset` object in the `tools` array.